Someone working on Windows who wants Claude to operate graphical apps can't get that from the Claude Code CLI, where the capability requires macOS 14 or later. Looking for `computer-use` under `/mcp` in a Windows terminal won't turn it up. The route for Windows users is computer use in the Desktop app, where a toggle in Settings enables it.